**I'm running a lunch-and-learn on the Claude Messages API for people who have each sent exactly one request. Which topics count as fundamentals?**

Put multi-turn conversations, system prompts and stop reasons on the agenda. All three are core patterns of using the Claude Messages API, and the "Using the Messages API" guide teaches them along with other core patterns.

A handy starting point is the request your audience already knows. In the PHP SDK it carries a single user message:

```php
$message = $client->messages->create(
    model: Model::CLAUDE_OPUS_5_6,
    maxTokens: 1000,
    messages: [
        [
            'role' => 'user',
            'content' => 'What should I search for to find the latest developments in renewable energy?',
        ],
    ],
);
```

That is one question and one answer. The three patterns are the next step, and your colleagues will use Messages API patterns in every Claude integration they build.